`response.Content`, in the Anthropic Go SDK, is the list of content blocks in a Messages API reply, and code execution output arrives among those blocks. Each block is a union value, so a program calls `block.AsAny()` and switches on the concrete type. Three cases concern code execution: `anthropic.ServerToolUseBlock` for the tool call, and `anthropic.BashCodeExecutionToolResultBlock` and `anthropic.CodeExecutionToolResultBlock` for results.

```go
for _, block := range response.Content {
    switch b := block.AsAny().(type) {
    case anthropic.ServerToolUseBlock:
        fmt.Println("call:", b.Name)
    case anthropic.BashCodeExecutionToolResultBlock:
        fmt.Println("bash result type:", b.Content.Type)
    case anthropic.CodeExecutionToolResultBlock:
        fmt.Println("code result type:", b.Content.Type)
    }
}
```